**Review checklist for a Python MCP server**

This checklist applies the conventions of the "Python MCP Server Implementation Guide", part of the mcp-builder skill in Anthropic's anthropics/skills repository. It suits an MCP (Model Context Protocol) server written with FastMCP, the MCP Python SDK's framework, in which tools are registered with the `@mcp.tool` decorator.

**Server name**
- The name follows `{service}_mcp`, in lowercase with underscores, a pattern the guide says Python servers must follow. Its examples are `github_mcp`, `jira_mcp` and `stripe_mcp`.
- It describes the integrated service or API and is easy to infer from the task description.
- It stays general instead of pointing at specific features, and it contains no version number or date.

**Tool names**
- Each one is snake_case, clear and action-oriented, in the manner of "search_users", "create_project" or "get_channel_info".

**Annotations**

Compare the `annotations` dictionary passed to `@mcp.tool` with the guide's example, which holds a human-readable "title" and four boolean hints:
- `readOnlyHint` set to `True` indicates that the tool does not modify the environment.
- `destructiveHint` set to `False` indicates that it performs no destructive operations.
- `idempotentHint` set to `True` indicates that repeated calls have no additional effect.
- `openWorldHint` set to `False` indicates that it does not interact with external entities.

**Pydantic v2 usage**

Pydantic models validate tool input, and the guide wants the v2 forms:
- Configuration lives in `model_config`, with no nested `Config` class.
- Validators use `field_validator`, because `validator` is deprecated.
- Code calls `model_dump()` where older code called the deprecated `dict()`.